**A local server inside the Mac app**

Any document open in the Sketch Mac app can be used with Claude through a server that runs on the user's device. That server ships as a built-in part of the app itself. Its name is the Sketch MCP server, and it is the local server that the Sketch listing on the Claude marketplace connects Claude to for exploring, editing and exporting designs.